**Hi! I appended a follow-up question to the last `user` message in the Python async tools sample. A colleague says `add_results` will trip on that. Is she right?**

She is. The sample loop for async tools on the Claude Messages API, based on the tutorial "Build an async tool loop", sends a single user message at the start. Its `add_results` function, which writes tool results into `messages`, assumes that the last message contains nothing but results, and it rebuilds that message.

For a conversation with follow-ups, change three things. Keep the user's text in its own storage, separate from the results. Make `add_results` responsible for building every `user` message. Inside each message, place the tool results first and the user's text after them.